An `@` sign before the snapshot date in a model ID, as in `claude-haiku-4-5@20251001`, is the form used on Claude Models on Google Cloud (Google managed). The same model is written with a hyphen in that position after migration: `claude-haiku-4-5-20251001`. The hyphenated form is what Claude Models on Google Cloud (Anthropic managed) uses, and the substitution applies if your model is earlier than Claude 4.6.